**Questions from a reviewing lawyer about infringement-triage memos**

These answers concern the `/infringement-triage` skill in the ip-legal (IP Counsel) plugin of Anthropic's claude-for-legal repository, which instructs Claude to produce a flag list on possible IP infringement.

*Why does the memo read so directly?*
The skill prescribes it. Claude is told to proceed factor by factor and flag by flag and to leave out hedging prose, because the guardrail printed at the top already handles scope. The goal is that the reader leaves knowing the flagged factors, the applicable defenses and the next move toward either asserting or standing down.

*Why is no letter attached when the flags favor us?*
Claude is instructed not to generate one automatically. The skill places the decision to assert with the approver and not with the triage. It drafts no cease-and-desist, takedown or complaint. The first two are handled by `/ip-legal:cease-desist` and `/ip-legal:takedown`, separate skills that are gated by the approval chain recorded in the practice profile, the configuration written during the plugin's cold-start interview.

*Will the skill quote its analysis to the other side?*
It will not. Quoting outputs to counterparties is listed among the things the skill does not do, with the note "Privileged if the header applies." The header in question is the work-product header prepended to the memo.

*Part of the conduct happened abroad. Does the memo cover defenses there?*
Not if those jurisdictions lie outside the triage's scope. The skill does not evaluate jurisdiction-specific defenses beyond that scope. For cross-border facts, Claude's instruction is to flag that foreign-law analysis is required.